**Guarding `updateModelContext` and `sendMessage`**

`app.updateModelContext` and `app.sendMessage` are the `@modelcontextprotocol/ext-apps` methods through which an MCP App widget talks to Claude. In the supersession pattern, where older copies yield to the newest, every call to either method needs a guard, because the election has no effect if outdated copies keep sending. This TypeScript cart example checks the `superseded` flag in the helper and again in the click handler that triggers it:

```ts
function updateModelContext() {
  if (superseded) return;
  app.updateModelContext({
    content: [{ type: "text", text: `Cart has ${items.length} item(s): ${items.join(", ")}.` }],
  });
}

addButton.onclick = () => {
  if (superseded) return;
  items.push(pickRandomItem());
  render();
  updateModelContext();
};
```